**`startSharingExternalSource(source)`**

`startSharingExternalSource(source)` is a method of the Share Helper (`IZoomVideoSDKShareHelper`) in the Zoom Video SDK for Linux. It takes an `IZoomVideoSDKShareSource` object and shares that custom source. The singleton-hierarchy guide in the partner-built Zoom plugin (anthropics/knowledge-work-plugins) shows the object created from an application class called `MyShareSource` and then passed to the method. Here `video_sdk_obj` is the SDK object from `CreateZoomVideoSDKObj()`.

```cpp
IZoomVideoSDKShareHelper* share = video_sdk_obj->getShareHelper();

// Custom share source
IZoomVideoSDKShareSource* source = new MyShareSource();
share->startSharingExternalSource(source);
```